Fifteen rows into a spreadsheet of speed-up ideas, the developer of a hiking-route briefing app has no idea which to try first. The app makes one Claude API call with a short prompt and gets back a long written briefing.

Most latency levers won't earn a place on any given workload, so the way to choose is to match levers to where the wait is. Here it is long visible output, which points to an output shape or structured outputs first, then fast mode (which costs more) or a different model. Other rows drop off with a reason each. Prompt caching on a short prompt can gain too few seconds to see, message threads don't suit one-call tasks, and there is no agent loop to tighten. A short list with reasons beats a complete one, though the developer's own interest is enough to add or remove a lever.